**How to configure an overnight job with the Python Agent SDK**

Suppose a nightly job summarizes failing tests, runs with nobody watching, and must hand back validated JSON.

1. **Start from Claude Code's own system prompt.** The `SystemPromptPreset` shape needs `type` set to `"preset"` and `preset` set to `"claude_code"`. Put the job's extra instructions in the optional `append` string, which is added to the preset prompt.
2. **Ask for structured output.** Give `output_format` a `dict` with two required keys: `type`, which must be `"json_schema"`, and `schema`, which holds your JSON Schema definition.
3. **Plan for outages.** Retry behavior belongs to the Claude Code CLI subprocess, which reads it from environment variables passed as strings through `ClaudeAgentOptions.env`. Ordinarily `CLAUDE_CODE_MAX_RETRIES` allows `10` API retries by default and no more than `15`, and every retry has a fresh `API_TIMEOUT_MS` window in which to wait for response headers. To wait through a longer outage, set `CLAUDE_CODE_RETRY_WATCHDOG=1`, and Claude Code keeps retrying transient capacity errors.

```python
import asyncio
from claude_agent_sdk import query, ClaudeAgentOptions


async def main():
    options = ClaudeAgentOptions(
        system_prompt={
            "type": "preset",
            "preset": "claude_code",
            "append": "List each failing test by name.",
        },
        output_format={
            "type": "json_schema",
            "schema": {
                "type": "object",
                "properties": {
                    "failing": {"type": "array", "items": {"type": "string"}}
                },
            },
        },
        env={"CLAUDE_CODE_RETRY_WATCHDOG": "1"},
    )
    async for message in query(prompt="Summarize failing tests", options=options):
        print(message)


asyncio.run(main())
```

On Claude Code v2.1.199 or later, setting the retry watchdog also lifts the cap of `15`, and the default retry count for other transient errors becomes `300`.